The Zoom plugin for Claude is a partner-built plugin in Anthropic's knowledge-work-plugins GitHub repository. Its virtual-agent skill includes an iOS concept page titled "iOS WKWebView Lifecycle", which sets out seven steps in order. They are: create the configuration, add user scripts, register message handlers, present the webview with the campaign URL, process callbacks, route navigation, and remove the handlers at teardown. The page lives at `partner-built/zoom-plugin/skills/virtual-agent/ios/concepts/webview-lifecycle.md`.